Users of a meeting-notes product link their calendar once, and an agent relies on that link afterwards. Support learns that a link has gone dead only when someone writes in. The team wants to show a "reconnect your calendar" banner first.

Claude Managed Agents has a webhook for this case: `vault_credential.refresh_failed`. It fires when a vault credential of type `mcp_oauth` cannot be refreshed, either because the refresh token is invalid or because the OAuth server returned an irrecoverable error.

The team adds that event type to its endpoint, since an endpoint receives only the events it is subscribed to. The delivery holds only the `type` and `id`, so the handler fetches the credential with a `GET` call and then raises the banner for the matching user. Webhooks are in beta on the Claude API and Claude Platform on AWS.